A computer science student, Amara, wants to start a small chat assistant for her study group. She knows TypeScript and needs the smallest piece of code that opens a conversation with Claude, says something, and reads the answer.

The Claude Agent SDK V2 Session API, identifiable by its `unstable_v2_` function prefix, does this in three lines:

```typescript
await using session = unstable_v2_createSession({ model: 'sonnet' });
await session.send('Hello!');
for await (const msg of session.stream()) { /* ... */ }
```

The first line calls `unstable_v2_createSession` with an options object that selects the model, here `'sonnet'`, and produces a session, the object that holds the conversation. The second line sends her message. The third iterates over the messages that the session streams back, and the loop body is where Amara puts her own handling, such as printing each `msg`.